`/v1/organizations/compliance_settings` is the path for reading and changing the Compliance API setting on Claude Platform on AWS, where it supports get and update. The Compliance API itself is how an organization on Claude Platform retrieves audit and activity data. The choice of key matters when calling it, because a Console Admin API key reaches only part of the Compliance API.